A developer at a florist's delivery service computes "the last seven days" from the current clock time, 14:20 UTC, and gets two different Claude token totals: one from a daily breakdown and one from a single summary row.

The two reads cover different windows. The beta Usage and Cost Analytics API (`GET /v1/organizations/analytics/usage` and `/cost`) rounds both `starting_at` and `ending_at` down. With `time_bucket_width` set, they fall to a UTC bucket boundary, so under `1d` 14:20 becomes 00:00. With no bucket width they fall to the hour, so 14:20 becomes 14:00.

To make the reads comparable, both ends go on a boundary that neither read shifts. Since one read uses `1d` buckets, that is UTC midnight:

```
starting_at=2026-09-07T00:00:00Z&ending_at=2026-09-14T00:00:00Z
```